The `content` list of a Bash result in the Claude API's code execution tool holds the `file_id` of each captured file, but Claude is never given that list. The tool description does instruct Claude to share files by copying them into `$OUTPUT_DIR`, the per-command capture directory. When your application depends on getting a file, prompt Claude to do the copy and list the directory within one command, so that the `ls` output confirms the capture:

```bash
python /tmp/make_report.py && cp /tmp/report.pdf "$OUTPUT_DIR/" && ls "$OUTPUT_DIR"
```